To reach a Zoom Team Chat chatbot's webhook handler from a terminal, without triggering an event inside Zoom, a developer can post a small JSON payload to it directly. The commands below set a base URL for a dev host listening on port 4000 and send a POST with a JSON content type:

```bash
WEBHOOK_BASE_URL="http://YOUR_DEV_HOST:4000"

curl -X POST "$WEBHOOK_BASE_URL/webhook" \
  -H "Content-Type: application/json" \
  -d '{"event":"test"}'
```

A rejection at the signature check is the anticipated outcome. This procedure appears under "Manual Testing" in the Team Chat webhook guide of the Zoom plugin, a Claude plugin in the anthropics/knowledge-work-plugins repository.